Seeing both `/deploy` and `/my-plugin:deploy` in Claude Code, or finding that Claude treats `reviewer` and `my-plugin:reviewer` as two subagents, is expected right after a migration to a plugin. Copying skills and agents into a plugin doesn't stop the originals from loading while they still exist in the project's `.claude/` directory. The unprefixed names come from those originals. The other names belong to the plugin's copies, which Claude Code labels with the plugin-name prefix, here `my-plugin:`.